**Can an agent prep a product demo for an event?**

Jess Yan, product manager for Claude Managed Agents, uses one for that purpose. Her demo building agent, built on Managed Agents, has access to three kinds of material: demo GitHub repos, branding assets and an event deck. With those inputs it turns prebuilt templates into a polished demo tailored to the relevant audience, such as a conference or a customer meeting. Yan lists it in "Product development in the agentic era" as one of the bespoke agents she spins up for a specific "job to be done."